An AWS Marketplace private offer arranged for one of Amazon Bedrock or Claude Platform on AWS does not automatically apply to the other. Negotiated discounts behave the same way and are not carried between the two platforms by default. To establish commercial terms for Claude Platform on AWS, a customer works with its Anthropic account representative.